A drone-survey company has pilots, map makers and sales staff in separate Slack channels, and each group wants Claude tuned differently. So far someone opens each channel's page in claude.ai and edits it by hand.

The Claude Tag API does this from code. Claude Tag settings control whether Claude is on in Slack and how it behaves, including its instructions and its model, and the API changes them without a visit to each channel in claude.ai.

Three conditions apply. The organization must be on Claude Enterprise, since no other organizations have access. The API is in beta, under the header `experimental-claude-tag-2026-10-21`. And the sample calls expect an Enterprise Admin API key in the `ANTHROPIC_API_KEY` environment variable. With those in place, the Python client is created with `anthropic.Anthropic()`, and the operations are under `client.beta.organization.claude_tag`.